**Q: Zoom Video SDK, Vue 3. How do I show and remove other people's video?**

Listen for the client event `peer-video-state-change`, as the Vue 3 example in the Zoom plugin for Claude (anthropics/knowledge-work-plugins) does. The payload carries an `action` and a `userId`. When `action` is `'Start'`, the handler calls `attachVideo` on the media stream at `VideoQuality.Video_360P` and appends the returned element to the video container. For any other action it calls `detachVideo` with that `userId`. Below, `stream` and `videoContainer` are refs holding the media stream and the container `div`.

```typescript
zmClient.on('peer-video-state-change', handleVideoChange);

const handleVideoChange = async (payload: { action: string; userId: number }) => {
  if (!stream.value || !videoContainer.value) return;

  if (payload.action === 'Start') {
    const element = await stream.value.attachVideo(
      payload.userId,
      VideoQuality.Video_360P
    );
    videoContainer.value.appendChild(element);
  } else {
    await stream.value.detachVideo(payload.userId);
  }
};
```